A delegated task might read as if it authorizes a tool call, yet in a Claude Managed Agents (beta) multiagent session it carries no weight as your intent. Messages from the primary thread's agent to a subagent don't count, and since your client never writes in a subagent's thread, nothing found there counts either. What can change the server's decision from deny to allow is your own `user.message` event. These rules govern the `auto` permission policy.